**Worked example: reading a Clay request in Claude**

The Claude marketplace listing for Clay suggests a sample request that a user could type into a Claude conversation:

> "Find VP-level finance leaders at Okta who joined in the last 6 months"

The sentence is ordinary language, and it packs in four criteria.

1. Company: Okta is the target account, the organization being researched.
2. Seniority: the people sought are at the vice president (VP) level.
3. Function: they lead in finance.
4. Timing: they joined within the last 6 months.

For requests like this one, the listing says that Clay returns its results directly in the chat. The user therefore reads the answer in the same place where the question was asked.

A search for people is one part of what Clay claims to cover in Claude. Its listing describes using Clay's contact databases, enrichment providers (services that add data to a record) and AI agents for account research, for verified and enriched contact info, and for drafts of personalized outreach.

Seven tools are named for this work. `find-and-enrich-contacts-at-company`, `find-and-enrich-list-of-contacts` and `add-contact-data-points` refer to contacts in their names. `find-and-enrich-company` and `add-company-data-points` refer to the company alone. The remaining two are `get-existing-search` and `get-credits-available`.